**Q: I keep seeing AthenaHQ mentioned among Claude plugins. What kind of product is it?**

AthenaHQ describes itself as a Generative Engine Optimization (GEO) and Answer Engine Optimization (AEO) platform. Its purpose is to measure how brands appear across AI answer engines and to help improve that appearance. The measuring side uses analytics such as share of voice, mention rate and citation rate, while the improving side includes workflows for briefs, drafts and content. AthenaHQ has a plugin in the Claude marketplace, through which authorized users can study their visibility and manage their AthenaHQ workspace from Claude.